The "Fast Decision Tree" of the Team Chat preflight runbook, part of the Zoom plugin in anthropics/knowledge-work-plugins, covers two cases of partial success. If OAuth works but message sends fail, it attributes the problem to wrong scopes or an app type mismatch. If a call works with curl but fails in the browser, it points to a blocked client or cached old JavaScript.